About 90% of what was needed for production, delivered as a working environment in roughly two and a half hours: that was the result when a product manager set out to add native mobile app building to Base44. Native mobile infrastructure had earlier been work that only engineers with mobile expertise could change. According to Anthropic's customer story of July 15, 2026, the product manager pointed Claude Fable 5 at the job.